Desktop 3P is a page at claude.ai under Organization settings (https://claude.ai/admin-settings/desktop-deployment) where an organization can set its provider or gateway. Using it changes which instructions apply to central configuration. An organization that set its provider or gateway there follows the Enterprise Admin Console guide instead of the guide to Claude Code server-managed settings, the Teams and Enterprise feature that delivers settings from Anthropic's servers.